Dmitri maintains a Python agent on the OpenAI Agents SDK that tidies up internal code repositories. Over time he has written his own helpers for opening files, changing them, searching text and running shell commands, plus a patch that reports progress to his team's chat. He would rather stop maintaining them.

Porting to the Claude Agent SDK covers these needs, because it runs on the same runtime as Claude Code. The ported app inherits the built-in Read, Edit, Bash and Grep tools, a layered permission system for gating what the agent can touch, and automatic prompt caching. It also gets direct access to the event stream, which serves progress streaming or mid-run interception.

Built-in tools are added by name to `allowed_tools` in the agent's configuration object:

```python
from claude_agent_sdk import ClaudeAgentOptions

options = ClaudeAgentOptions(
    model="claude-sonnet-5-5",
    allowed_tools=["Read", "Grep"],
)
```